**Q: Raw responses from the Compliance API Activity Feed contain attestation records, yet nothing shows in the SIEM. Our router maps each `type` to a handler function. Where are they going?**

Look at what the router does with a `type` that has no mapping. Security posture activities have the type `org_security_control_attestation_updated`. If your integration was never taught that value and discards what it doesn't know, the activities are fetched from the full feed and then lost in your own code.

For these activities to arrive through an existing full-feed integration, the handler must pass through any `type` it doesn't recognize. Make forwarding the activity the fallback path. Give unrecognized field values the same treatment, so that a known type with an unfamiliar value also reaches the SIEM.